**Dual-seat Claude Enterprise plans and custom roles**

A dual-seat Claude Enterprise plan has two seat types, Chat and Chat + Claude Code. On these plans, custom roles don't override seat-level restrictions. A member assigned to a Chat-only seat can't access Claude Code even if their custom role grants it. The limit also runs in reverse: a member whose custom role doesn't grant the chat capability has no chat access, whatever their seat type. Role structure should be planned with seat assignments in mind.